Starting from a repository's main checkout is the remedy when Claude Code on macOS, Linux, or WSL won't upload a linked worktree with a sparse checkout. `git sparse-checkout` writes to the worktree's `config.worktree` file, which the upload doesn't accept, and a worktree Claude Code created with `worktree.sparsePaths` is turned away too. The main checkout of a plain `git clone` fixes other unsupported layouts: submodules, clones made with `--separate-git-dir`, `--shared`, or `--reference`, checkouts with `core.worktree` set, and repositories with reftable-format refs. All of these are limits of the repository bundle that `claude --cloud` uploads for a cloud session.